Helen leads developer enablement at a retailer and wants engineers to see reminders about internal conventions while Claude Code is working. Her current method, a pinned chat message, goes unread.

The spinner tips in Claude Code can carry those reminders. The `spinnerTipsOverride` setting was extended in Claude Code 2.1.247 (August 26, 2026) so that organizations can rotate their own tips alongside the built-in ones. Three things were added: entries of the shape `{id, text, cooldownSessions, priority}`, a `tipsFile` option, and a `label` option.

Helen writes one entry per reminder, filling in its `id`, `text`, `cooldownSessions` and `priority` fields, and configures them through `spinnerTipsOverride`. Her tips then take turns with the ones that ship with Claude Code. Engineers need 2.1.247 or later for these additions.